**`mock.session`**

`mock.session(on)` is a ready-made mock from the `claude-code/testing` kit for Claude Code mods, available in Claude Code v2.1.293 or later. It takes the test function's `on` argument and returns a mock session. That object's `appended()` method lists every row the mod added to the conversation through `$.session.append`, ordered from oldest to newest.

```typescript
const session = mock.session(on)
// after firing events:
const rows = session.appended()
```